`subsession-invite-to-join` is one of the subsession events in the Zoom Video SDK for Web. It fires when the user is invited to join a subsession, and its payload consists of two strings, `subsessionId` and `subsessionName`. The events reference in the Zoom plugin, a partner-built Claude plugin in Anthropic's knowledge-work-plugins repository, shows this registration:

```typescript
client.on('subsession-invite-to-join', (payload: {
  subsessionId: string;
  subsessionName: string;
}) => {});
```